**Did the response involve a remote tool at all?**

To tell whether Claude called a tool on a Model Context Protocol (MCP) server, scan the content blocks of the Claude API response. With the MCP connector (beta), each call leaves a block giving an `id`, the tool's `name`, the `server_name` and the `input` arguments:

```json
{
  "type": "mcp_tool_use",
  "id": "mcptoolu_014Q35RayjACSWkSj4X2yov1",
  "name": "echo",
  "server_name": "example-mcp",
  "input": { "param1": "value1", "param2": "value2" }
}
```

The `type` value to filter on is `mcp_tool_use`.